**Q: So if something had a big week, inventory-planner uses that faster rate to warn me about running out, but doesn't use it to decide the order size. Have I got that right?**

A: Yes. The inventory-planner skill in Anthropic's Small Business plugin gives its two sales rates separate jobs and names both on each line. The higher of the 7-day and 28-day rates says when the item runs out, so a strong week moves the projected stockout earlier. The 28-day rate says how much to buy, even when the past week was faster. The skill's reason, in its own words, is that "Sizing a 60-day order off a one-week spike is how cash ends up in a pallet."